**Q: A colleague told me to click "Share" on my Claude artifact, but mine has a "Publish" button. Is something broken?**

Nothing is broken. You have a legacy artifact, one made in a chat. Legacy artifacts display "Publish" or "Share & copy link" where other artifacts display "Share," and they're shared through those buttons under their own rules. Your colleague's steps for the "Share" menu don't match what you'll see.

One other kind of artifact is also handled separately. Live artifacts are Claude Cowork artifacts created before August 19, 2026, and they come with sharing rules of their own, so standard sharing instructions shouldn't be assumed to cover them.